Shared context matters most where subagents run in a chain, so an eval for a multi-agent system should have a task for each chain listed under `chains_with` in the inventory and seen in production on the coupling map. It should also weight subagents roughly by traffic and, for a conversational product, contain multi-turn tasks. In Anthropic's single-agent-loop-kit, the Baseline step asks for exactly this set when it passes the work to `/claude-api build-eval`, along with a description of existing evals so that they are extended rather than rebuilt.